**Q: Where's the setting that lets Claude control my screen and apps? I've been through the Linux desktop app twice and can't find it.**

You haven't missed anything. That capability is called Computer Use, meaning app and screen control, and it isn't available in the Linux beta of the Claude desktop app.

The app on Linux does include Chat, Cowork for longer agentic work, and Claude Code. Inside the desktop app, Claude Code offers parallel sessions, visual diff review, an integrated terminal and editor, and live app preview. None of those adds Computer Use, so a task that depends on Claude operating other apps or your screen through that feature can't be done in the Linux app yet.